**I assumed that when my Claude model is retired, the new one starts from zero and I have to explain all my preferences again. Is there any way around that?**

A new Claude model doesn't have to start cold. Anthropic recommends two things for model transitions: enabling memory, and allowing Claude to search your past chats. Both can help a new model learn your preferences and communication style and adapt to them immediately. Someone who has spent months chatting with an older model in a particular style, for instance, can turn these on so the newer model has that history to learn from. Anthropic notes that strategies like these aren't perfect and go only so far toward replicating the experience of a specific model.